A drone-survey company runs its report-drafting agents on GKE, using a self-hosted Claude Managed Agents server that calls Claude Models on Google Cloud (Google managed). The developer is asked which account those calls will be made as, and what that account must be allowed to do.

The server relies on Google Application Default Credentials, which resolve to one of two things: the file named in `GOOGLE_APPLICATION_CREDENTIALS`, or the service account that Compute Engine, Cloud Run, or GKE attaches. Three items must then be in place:

1. The identity holds `roles/aiplatform.user` on the project.
2. The project has the `aiplatform.googleapis.com` API enabled.
3. The project has the Claude models that the agents use enabled.

On Kubernetes the server chart passes no Google Cloud variables, so this team supplies the identity through workload identity and `server.serviceAccountName`.